**Receiving other participants' audio (Zoom Video SDK for Linux)**

Hearing the other people in a session takes two pieces of work in the Zoom Video SDK for Linux. The app implements audio callbacks in its `IZoomVideoSDKDelegate`, and it subscribes to raw audio through the audio helper. The opposite operation is spelled `unSubscribe()`, with a capital S. Per the Zoom plugin's video-sdk skill, the subscribing call is `subscribe()` on `IZoomVideoSDKAudioHelper`.

```cpp
// Subscribe to raw audio callbacks
audio->subscribe();
```